**I'm the admin. If I set `outlook_send_mail` to Always allow in Claude's Microsoft 365 connector, when does that reach our users?**

Right away, with some conditions. It's one of 11 tools for which Team and Enterprise users otherwise can't choose Always allow. Save the setting on or after November 9, 2026, and on each Microsoft 365 connector if your organization has more than one; the limit then ends for that tool and users can choose Always allow. A user who picked Always allow for it in the past may see that choice take effect immediately, so Claude can stop asking that person. In organizations that have enabled HIPAA, setting Always allow doesn't end the limit.